An administrator named Viktor keeps a Go script that prints his organization's request caps for a weekly capacity meeting. He labels each row using a lookup table of his own, keyed on `group_type`, and he also wants more context on the caps listed for each workspace.

Two releases of the Anthropic Go SDK changed the rate limits data he reads. Version 1.74.0 (2026-09-18) added `group`, which includes a `display_name`, to rate limits and deprecated `group_type`. Viktor should move off the deprecated field and print the `display_name` from `group`, which can take the place of his hand-made labels.

Version 1.76.0 (2026-09-28) added `include_inherited` and `source` to workspace rate limits. Those two were added for workspace rate limits specifically. Upgrading the script to 1.76.0 or later gives him `group`, `display_name`, `include_inherited` and `source`.